New wording for an issue tracker's tools can be rolled out from a pipeline, provided it meets the rules for Bundle instructions. Sessions already underway in Slack won't receive it; later ones will. In the Claude Tag API (beta, Claude Enterprise organizations only), the wording lives on a Bundle, a named set of access, and the Python SDK method that sets it is `bundles.update`. The Enterprise Admin API key needs `write:claude_tag`.

```python
client = anthropic.Anthropic()

new_text = "Look for an open issue before you file one."

bundle = client.beta.organization.claude_tag.bundles.update(
    "capp_011CZkZjLP1cWxj5EtMmdgbq",
    instructions=new_text,
)

print(bundle.instructions)
```